**It's labeled optional, so I can skip it, right?**

*Setting up OAuth for an MCP server behind a Claude Enterprise MCP tunnel. We rely on dynamic client registration, and I planned to leave **Registration endpoint (optional)** empty.*

In your case you have to fill it in. The field belongs to **Tunnel OAuth configuration**, the connector setting that stores the authorization server's URLs, and your type of OAuth client decides what goes there:

- **Dynamic client registration:** the field is required. Enter a URL of the same kind as **Token endpoint**, such as `https://auth.abc123.tunnel.anthropic.com/oauth/register`.
- **Your own OAuth client:** the field must stay blank.

Note that the form selects **Your own OAuth client** when the Owner turns the setting on, so tell the Owner that you want dynamic client registration.